**Reporting a background job that broke**

Toolpath generation at a CNC cabinet shop sometimes dies three minutes in, long after Claude was told that it had started. The shop's Python code returns strings like "ERROR" as if they were normal output. With async tools on the Messages API, the second `tool_result` for a slow call can mark the failure properly. In Anthropic's Python loop, the background function raises, and the loop inspects the finished future:

```python
error = future.exception()
if error is None:
    results.append({"type": "tool_result", "tool_use_id": tool_use_id, "content": future.result()})
else:
    results.append({"type": "tool_result", "tool_use_id": tool_use_id,
                    "content": f"{job}: {type(error).__name__}: {error}", "status": "failed"})
```

`job` is the stored identifier of the work, such as a cabinet's order name. A failure sends that identifier, the error type and the message with `"status": "failed"`. A success sends the output as `content` and has no `status` field. Don't add `is_error`: a block can't have both.